A small business owner who wants one weekly read on growth has four questions to settle: is the growth engine working, what are customers saying publicly and privately, what did competitors actually change, and which three growth actions deserve attention this week? Anthropic's Small Business plugin answers all four on one merged page. The skill that produces that briefing is named `marketing-monday`, and its instructions live in the GitHub repository anthropics/knowledge-work-plugins.